Sensor summaries from a beekeeping supplier's hives land in Google Cloud Storage. The developer works in Python, has `service-account-key.json` on disk, and would rather not assemble raw HTTP requests to give Claude read access.

The Python SDK covers the Claude Tag API (beta, Claude Enterprise organizations only, using an Enterprise Admin API key). The method `client.beta.organization.claude_tag.bundles.credentials.create` takes the Bundle ID as its first argument:

```python
from pathlib import Path

import anthropic

client = anthropic.Anthropic()

credential = client.beta.organization.claude_tag.bundles.credentials.create(
    "capp_011CZkZjLP1cWxj5EtMmdgbq",
    display_name="Cloud Storage reports",
    allowed_hosts=["storage.googleapis.com"],
    auth={
        "type": "gcp_service_account_key",
        "key": Path("service-account-key.json").read_text(),
        "scope": "https://www.googleapis.com/auth/devstorage.read_only",
    },
)

print(credential.id)
```

He swaps in his own Bundle's ID. `Path`, from `pathlib`, reads the key file as text, the scope asks for read-only storage access, and `credential.id` holds the new credential's ID, which starts with `apc_`.